Leaving credentials out of client construction is possible when the environment answers three questions for the Anthropic SDK: which federation rule to evaluate, which organization it concerns, and what JWT the identity provider issued. On Claude Platform's Workload Identity Federation, the rule goes in `ANTHROPIC_FEDERATION_RULE_ID` (`fdrl_...`) and the organization's UUID goes in `ANTHROPIC_ORGANIZATION_ID`. The JWT comes from either `ANTHROPIC_IDENTITY_TOKEN` or `ANTHROPIC_IDENTITY_TOKEN_FILE`. Two answers out of three do not suffice, since this direct path activates only with the full set.

```bash
export ANTHROPIC_IDENTITY_TOKEN="eyJhbGciOiJSUzI1NiIs..."
export ANTHROPIC_ORGANIZATION_ID="<organization UUID>"
export ANTHROPIC_FEDERATION_RULE_ID="fdrl_..."
```